**Rolling out a release while `disableAutoUpdates` is on**

`disableAutoUpdates` leaves the distribution of Claude Desktop releases to the administrator. Where SSH hosts have preinstalled programs, each new release follows three steps:

1. Install and check the release's remote server and Claude Code on every host, beside the old versions.
2. Update one pilot device for each operating system, and have each pilot user start a session on each kind of host.
3. Update the other devices.